**Q: We manage the custom outbound caller ID numbers on our company's Zoom Phone account and want to script it. What scopes do adding, listing and removing those numbers use?**

The granular-scopes reference in the Zoom plugin, published in Anthropic's knowledge-work-plugins repository, lists three granular OAuth scopes for an account's customized outbound caller ID numbers. Adding numbers uses `phone:write:customized_number`, listing them uses `phone:read:list_customized_number`, and deleting them uses `phone:delete:customized_number`. Each one is listed only with an `:admin` or `:master` suffix attached. The `:admin` forms are:

```
phone:write:customized_number:admin
phone:read:list_customized_number:admin
phone:delete:customized_number:admin
```

Swapping the ending to `:master` gives the other listed variant of each scope.